**Which failures move a directory server's health status**

Tool calls rejected over authentication problems count against a Claude directory server's health, while errors that a tool reports inside its own result do not. What remains is the request error share of tool calls over the last 30 days. At 2% or below, the server is marked Healthy; past 2% it becomes Worth a look, and past 5% it is Degraded. The status appears as the health badge, one of the developer portal's beta metrics.